**Q: So `fixes_only` means no new scan in Claude Security's ci-review?**

Yes. When the probe file `.git/claude-security-probe.json` sets `fixes_only` to `true` (and `branch_scan`, which is checked first, is not `true`), the Claude Security plugin's ci-review skill treats the scan as already done. It works from the report directory in the probe's `reports` folder that holds the file `CLAUDE-SECURITY-COMPLETE`.

Just two steps run on that directory: the suggest-patches step and the final short report. Four are skipped: scanning the changes, re-checking previously reported findings, writing the completion mark, and explaining the findings. The re-check stays skipped even where the patch step would normally send Claude on to it.